A mobile developer named Tomás committed a saved set of changelog instructions to `.claude/skills/` in his app's repository. He wants it to run in CI, but his workflow has only one step, and nothing has copied the repository's files onto the runner, the machine that executes the job.

With the Claude Code GitHub Action, a skill kept in the repository needs two things. Run `actions/checkout` first so the skill files are available on the runner, and then pass `/skill-name` as the `prompt` of the `anthropics/claude-code-action` step. The checkout step has to come before the Claude step. Tomás replaces `skill-name` with his own skill's name:

```yaml
steps:
  - uses: actions/checkout@v6
    with:
      fetch-depth: 1
  - uses: anthropics/claude-code-action@v1
    with:
      anthropic_api_key: ${{ secrets.ANTHROPIC_API_KEY }}
      prompt: "/skill-name"
```